When C# code needs the HTTP status, the headers or the unparsed body of a Claude API reply, the usual Anthropic C# SDK call hands back a deserialized class such as `Message` instead. The raw form of the call exposes `StatusCode`, `Headers` and `RawMessage`, the last holding the underlying `HttpResponseMessage`. You get that form by putting `WithRawResponse` in front of the HTTP method call, on either a client or a service.

```csharp
// client: AnthropicClient, parameters: MessageCreateParams
var raw = await client.WithRawResponse.Messages.Create(parameters);
var status = raw.StatusCode;
var responseHeaders = raw.Headers;
var httpMessage = raw.RawMessage;
```